How a member signs in determines whether the verified-domain rule for account activities in the Compliance API Activity Feed covers the event. An SSO sign-in, recorded under an `sso_login_*` type, is not on the list of activities that belong to an account. An email-link or social sign-in is on it, along with signing out and deleting the account, so these are recorded only if the parent organization has verified the member's email domain. Their types are `magic_link_login_succeeded`, `social_login_succeeded`, `user_logged_out`, and `account_deleted`.